**Q: We're on a Team plan, and our Slack has plenty of people who aren't in our Claude organization. I'm the Owner. Can I make Claude respond only to our own account holders, everywhere in Slack?**

You can limit it, with one exception. Claude Tag on Team plans has a setting called **Restrict to your organization**, which limits Claude to people who have a Claude account in your organization. You'll find it under **Claude's access**: open the **Channels** tab, select the **Slack** row, and go to the **Advanced** tab.

The exception is Slack Connect channels. The limit applies only outside them, so don't rely on this setting to control who invokes Claude in a Slack Connect channel. Direct messages are governed by the restriction too.